To run a local server with fewer privileges than your account has, put it in a container, sandbox or VM, because the Model Context Protocol (MCP) will not draw that line for you. Security fencing falls to the host application and to the machine's operator. Both of the real choices happen before the server process starts: picking what to install, known as provenance, and picking how to run it, known as isolation.